**Do all paginated Compliance API endpoints share one stop condition? I'm about to add local and remote sessions to an exporter that already handles projects.**

Sessions are the exception. Like projects, the local and remote session endpoints use page tokens: you pass the response's `next_page` back as `page`. Unlike projects and the other paginated Compliance API endpoints, they don't return `has_more`. For sessions and session messages, keep going until `next_page` is `null`.

Sort order also differs within this family. Sessions are listed newest first, while session messages are oldest first by default. On the local session endpoints, plan to finish each pass through the pages within 24 hours, since their tokens don't hold up over longer pauses.